**What `updated_at` misses on a plugin**

`updated_at` on a plugin in the Claude Enterprise Plugins API normally shows which plugins have new content or a new served version. It has gaps. A change to `content_scan` alone, such as a scan verdict that arrives later, leaves it unmoved. A waiting version, one that is stored and not yet served, moves `updated_at` when it becomes the served version but not necessarily when it is stored. Compare `latest_version_id` with the value from your last run to catch one.